`bashOutputMaxChars` is a Claude Code setting that controls how many characters of command output Claude receives inline when a Bash or PowerShell command succeeds. Output longer than the limit is saved to a file by Claude Code, and Claude is given a short preview along with that file's path. The key requires Claude Code v2.1.261 or later, and it can be placed in user, project, local or managed settings.